# Self-test: true or false on browser state reporting

These statements concern the `browser_state` block that your application returns in tool results for Claude's browser use tool (`browser_toolset_20260801`). The block lists open tabs in `tabs` and side effects in `state_changes`.

**1. In a turn with several calls, all tab changes can be collected onto the final result.**
False. Each change is attached to the result of the call during which it took place.

**2. A `list_tabs` call right after `switch_tab` in the same turn can skip its block.**
False. Every successful tab-management result gets a block, even one that repeats state reported moments earlier.

**3. Attaching the block to every successful click floods Claude with repeated tab lists.**
False. The Tab Context footer, which the API renders from `tabs`, is deduplicated, so unchanged state adds nothing.

**4. A tab that a page opens by itself after a click is reported on that click's result.**
True. Return text like `Clicked element ref_5.` plus a block with all tabs, `"active": true` on whichever one your executor left active, and `"state_changes": [{"type": "tab_opened", "tab_id": "tab-2"}]`. The `tool_result` includes `"toolset_name": "browser"`. Otherwise Claude needs `list_tabs` to discover the tab.

**5. The `url` in `download_started` is the link that was clicked.**
False. It is the final address serving the file after redirects.

**6. A canceled download is reported as `download_failed`.**
True. The entry has `download_id` and `url`, plus `error` when the browser supplies a reason.

**7. A multi-line browser message can go into `error` unchanged.**
False. Newlines are control characters, which `error`, `url`, `path` and `download_id` all forbid, along with Unicode line or paragraph separators. Each field is capped at 4,096 characters.

**8. `size_bytes` may appear on `download_failed`.**
False. Entries carry only their type's fields; this non-negative integer belongs to `download_completed`.